**If I set an expiry on a Claude Files API upload, is the file guaranteed to be deleted?**

*I'm using `expiresInSeconds` in the Anthropic Java SDK and have been treating it as an automatic delete timer. Fair assumption?*

Don't assume that. Expiry in the Files API is not a guaranteed-deletion control. What `expiresInSeconds` does is set when the file expires, between 3,600 and 7,776,000 seconds (1 hour to 90 days) after upload, and a message that references the file after that point fails. That behavior is not a promise about deletion. Before you depend on expiry for data handling, read the File expiration topic in the Claude Platform Files documentation.